**Is the memory directory in your sandbox the store itself?**

On infrastructure that you run, what an agent reads and writes under `/mnt/memory/<store-name>/` is a downloaded copy, and the store stays hosted by Anthropic. Changes are synced on an interval. Where Anthropic runs the container (`config.type: "cloud"`), the store appears instead as a live FUSE mount at `/mnt/memory/<name>/`. For Claude Managed Agents (beta) environments of type `self_hosted`, the download and the periodic sync are the work of `EnvironmentWorker` in the Python, TypeScript or Go SDK.